**`ecdh-sha2-nistp521` on an SSH server used by Claude Desktop**

`ecdh-sha2-nistp521` is a key exchange method that Claude Desktop accepts for SSH sessions. Add it on the SSH server, or on the jump host if Desktop's error text says `jump host`. Anyone who signs in with a DSA key adds an ECDSA key first. Update OpenSSH, check `sshd_config` and the files in `/etc/ssh/sshd_config.d/`, and add the method to each `KexAlgorithms` line whose list doesn't start with a hyphen. After editing a line, test the configuration, then reload `sshd`:

```bash
sudo sshd -t
```

Keep one SSH login open until a second login works, so that you don't lock yourself out.